Restricting an agent to a chosen set of sites calls for `limited` networking with an explicit list of hosts in Claude Managed Agents (beta). The `unrestricted` mode offers nothing equivalent. It shuts out some hosts and leaves the rest of the internet open, without constraining where the agent goes or how it acts there. The hosts that it shuts out are those on a general safety blocklist, which is not an allowlist.